A project tag in Claude (beta, Enterprise plans) is made of two pieces. The tag is the category that spend is reported on, for example `cost_code` or `client_matter`. The value is the code itself, for example `CC-1042`. On any given project, each tag holds exactly one value, and a single project can carry up to 16 tags.